Markdown to Word is a plugin in the Claude marketplace, listed at claude.com/marketplace/plugins/markdown-to-word. It turns Markdown text into a Word document. The user pastes in the text to be converted, which can be notes, a README or an answer from the chat, and the plugin returns it as a .docx file.